# Design note: storage rules for an archive of remote sessions

This note sets the rules for a store fed by the Compliance API's remote session endpoints, which Claude Enterprise organizations call per session:

```bash
curl --fail-with-body -sS \
  "https://api.anthropic.com/v1/compliance/apps/sessions/remote/cse_01WpQrStUvXyZaBcDeFgHjK6/messages" \
  -H "x-api-key: $ANTHROPIC_COMPLIANCE_ACCESS_KEY" \
  -H "anthropic-version: 2026-10-21"
```

**Rule 1: the stored copy may become the only retrievable one.** A deleted session is no longer returned, and the Compliance API cannot recover its transcript. Deletion follows the parent object:

| Parent deleted | Sessions that go with it |
| --- | --- |
| Chat, including by the organization's custom conversation retention period | Cloud sessions Claude started from it |
| Scheduled task | Sessions its runs started |
| Project in the new projects experience, deleted by a user | Its conversation and thread sessions |

**Rule 2: chats and remote sessions are stored separately.** For Claude in Chrome, the browser extension with a Claude side panel, a chat can carry on as a remote session. Each record may hold content the other lacks, so neither is discarded as a duplicate.

**Rule 3: Claude Duet sessions are refreshed by timer.** These sessions, in beta with `product_surface` set to `claude_duet`, can receive new messages with no change to `updated_at`. The store refetches them periodically instead of comparing timestamps.

**Rule 4: Claude Duet records are labeled incomplete.** Refetching doesn't fill the known gaps. Omissions include Claude's half of voice calls; memory, internal tools, and the inputs and results of many other tools; banners for helplines and election information; and the turns Claude took earlier in a session moved over from another product. Downstream readers see this label so that a gap isn't mistaken for a failed sync.